**When my session request says only `"agent": "agent_abc123"`, how does Claude Managed Agents know which model and MCP servers to use?**

It reads them from the agent. In the Managed Agents beta, `model`, `system`, `tools`, `mcp_servers` and `skills` are top-level fields of the agent that you created earlier, and a session points to it. A plain string ID means the agent's latest version, while the object form names a specific one:

```json
{
  "agent": { "type": "agent", "id": "agent_abc123", "version": 4 },
  "environment_id": "env_abc123"
}
```

With either form, those five settings are not fields of the CreateSession request. The one exception is `{type: "agent_with_overrides", id, version?, ...}`, which lets a single session override them.